"App launch and permission strategy" is the first step of the Meeting SDK iOS lifecycle workflow in the Zoom plugin, a partner-built Claude plugin for planning, building and debugging Zoom integrations. The step covers camera and microphone permissions, and it can also include preparing the share path, which the workflow marks as optional. SDK initialization and auth callbacks come next, as the second step.